**Got a 400 on environment delete. How do I tell why?**

My request to remove an environment through the Claude API failed with status 400. Are there particular error codes for this call, and where in the response would I find them?

**Answer:** Check `error.details.error_code` in the response body. The beta Delete Environment endpoint (`DELETE /v1/environments/{environment_id}`) lists two specific codes for that field:

- `claude_code_key_creator_not_member`, sent with HTTP status 400
- `organization_on_hold`, also sent with HTTP status 400

Because both share the same status, the number 400 can't distinguish them, and your handler has to compare the `error_code` string. These two aren't the only possible failures either: like any method in the Claude API, this one can also return the general HTTP errors, so include a fallback branch.